# `whenToUse` Compared with `systemPrompt` in plugin-dev Agent Generation

In the AI-Assisted Agent Generation Template of the plugin-dev plugin, the JSON that Claude is asked to return has three fields. `identifier` is the agent name. The other two, `whenToUse` and `systemPrompt`, both speak about when the agent runs, but they differ in form and in destination.

```json
{
  "identifier": "agent-name",
  "whenToUse": "Use this agent when... Typical triggers include [scenario 1], [scenario 2], and [scenario 3]. See \"When to invoke\" in the agent body for worked scenarios.",
  "systemPrompt": "You are...\n\n## When to invoke\n\n- **[Scenario A].** [Description]\n- **[Scenario B].** [Description]\n\n**Your Core Responsibilities:**..."
}
```

| | `whenToUse` | `systemPrompt` |
|---|---|---|
| Form | Flat prose | Markdown with a bulleted section |
| Opening words | "Use this agent when..." | "You are..." |
| Scenarios | Named after "Typical triggers include" | Prose bullets under "## When to invoke", each a bolded name plus a description |
| What follows | A pointer to "When to invoke" in the agent body | "Your Core Responsibilities" |
| Place in `agents/[identifier].md` | Frontmatter `description` | Body below the frontmatter |

The remaining field, `identifier`, names the file and fills the frontmatter `name`.

The two fields are linked: the description lists triggers briefly and sends the reader to the body for worked scenarios. The body can also run well past the responsibilities. In the template's sample `code-quality-reviewer` agent, the system prompt has five parts: a role statement, "When to invoke", "Your Core Responsibilities", "Review Process" and "Output Format". Its review process covers code quality (duplication, complexity, clarity), security (OWASP top 10, input validation), best practices (error handling, logging, testing) and project-specific standards taken from CLAUDE.md.